The sandbox workspace of a smart-home voice assistant appears to have just one ceiling when a developer queries it from code. He wants the full picture, including the numbers that come down from the company level, and he wants to tell those apart from the ones set for the sandbox.

By default, the workspace endpoint of the Rate Limits API returns overrides only, meaning values stored on the workspace itself. Passing `include_inherited=true` adds the values inherited from the organization. Every limit value on this endpoint carries `source`, which says where `value` comes from:

* `{"type": "workspace"}` marks an override stored on the workspace.
* `{"type": "organization"}` marks a value inherited from the organization.

Without `include_inherited=true`, `source.type` is always `workspace`, so a short default response reflects how few overrides exist. The call requires Admin API credentials.